For next month's product walkthrough, a marketing manager wants people to fill in a sign-up form once and be accepted without anyone reviewing the list by hand. She asks the engineer who handles the Zoom integration what to send.

According to the meeting lifecycle example in the Zoom plugin (part of Anthropic's knowledge-work-plugins repository), a meeting with registration is an ordinary scheduled meeting, `type: 2`, with specific settings. Automatic approval comes from `approval_type: 0`, and `registration_type: 1` has attendees register once. The sample also sets `meeting_authentication: false`.

```javascript
const meetingWithRegistration = {
  topic: 'Product Demo',
  type: 2,
  start_time: '2025-03-15T14:00:00Z',
  duration: 60,
  settings: {
    approval_type: 0,  // Automatic approval
    registration_type: 1,  // Attendees register once
    meeting_authentication: false
  }
};
```

The engineer passes this object to the example's `createMeeting` helper, which posts it to `https://api.zoom.us/v2/users/me/meetings`.